`tool_choice={"type": "any"}` is a Claude API setting, passed to `client.messages.create` in the Anthropic Python SDK. It tells Claude that it must call one of the tools supplied in the request's `tools` list, while leaving Claude free to pick which one. This is a forced form of `tool_choice`. Claude Haiku 5.5 (`claude-haiku-5-5`) accepts it, but Claude Opus 5.5, Claude Sonnet 5.5, and Claude Fable 5.1 reject it with a 400. In this example, `tools` holds the tool definitions and `messages` holds the conversation:

```python
from anthropic import Anthropic

client = Anthropic()

response = client.messages.create(
    model="claude-haiku-5-5",
    max_tokens=4096,
    tools=tools,
    tool_choice={"type": "any"},
    messages=messages,
)
```